`SandboxManager.registerCommandNetworkLists` in the Anthropic Sandbox Runtime gives one invocation an allow list of its own, in addition to the configured one, for as long as it runs. Entries share the grammar, matcher and validation of `network.allowedDomains`. The call throws on an invalid entry, and on a `commandId` shorter than 22 characters (an unpaired surrogate does not count). The id must be unguessable; the README's example generates 128 bits of randomness as 22 characters.

```typescript
import { randomBytes } from 'node:crypto'

const commandId = randomBytes(16).toString('base64url')

SandboxManager.registerCommandNetworkLists(commandId, {
  allowedDomains: ['registry.example.org', '*.cdn.example.org:443'],
})
```